A designer arriving from brand work laid out a stock report with wide margins and generous empty space, and the head of research sent it back. The initiating-coverage report template in Anthropic's `anthropics/financial-services` repository states the expectation behind that reaction. It describes professional equity research as "EXTREMELY information-dense" and sets a target of 60-80% page coverage with minimal white space. Every page should be packed with interspersed text, charts and tables. In practice, each page holds 2-4 distinct elements, counting tables, charts and text blocks, and charts are embedded inline in the text paragraphs. The designer reworked the layout page by page, counting elements on each one and pulling charts into the paragraphs until coverage fell within the target range.